**Accounting for advisor usage in a Claude Managed Agents session**

Usage reports for Claude Managed Agents (beta) get an extra kind of line once an agent has an advisor, which is a second model that the primary thread consults during a turn. Take an agent on `claude-sonnet-5-6` configured with `"advisor": {"type": "enabled", "model": "claude-opus-5-6"}`. These notes explain how to read its numbers.

**Which rates apply.** A consultation is charged at the advisor model's rates. In this example the advice is priced as Claude Opus 5.6 usage, not Claude Sonnet 5.6 usage.

**Where the tokens are recorded.** They appear in two places: the usage of the advisor thread and the totals of the session. A report that adds advisor-thread usage on top of the session totals counts those tokens twice.

**How to find the threads.** Every consultation runs in a thread spawned by the platform. In the session's thread list, select the entries whose `agent` has the form `{"type": "advisor", "model": ...}`. The model there is the one you configured, and `parent_thread_id` is the primary thread.

**What the thread limit does not do.** The limit of 25 child threads leaves advisor threads out, so it cannot serve as a cap on how often the agent consults.

**What needs no tuning.** Prompt caching on the advisor's side happens automatically. The `advisor` member has only `type` and `model`, and no `caching` field exists on it.

**What a successful turn does not prove.** A completed turn is no evidence that advice arrived. When a consultation fails, or is abandoned through a `user.interrupt` that carries the advisor thread's `session_thread_id`, the agent gets a generic notice and carries on, and its turn does not fail.